**Sending SOCKS traffic through your own proxy too**

After you route the Claude Code sandbox's HTTP traffic to a proxy you run, SOCKS traffic from sandboxed commands can still go through the proxy built into Claude Code. To have your proxy handle both kinds, give the sandbox a SOCKS port as well: set `sandbox.network.socksProxyPort` in addition to `sandbox.network.httpProxyPort`, as in `{"sandbox": {"network": {"httpProxyPort": 8080, "socksProxyPort": 8081}}}`. When a corporate proxy is mandatory on your network, the forwarding to it is set up in your own proxy.